# Where things moved in Claude Desktop v5.1231.0

Several items in Claude Desktop had a new home after v5.1231.0 (2026-11-10). This passage sorts them by who was affected.

For Windows users, the app's data location became `%LOCALAPPDATA%\Claude-Data`. A new install began in that folder on Windows 10 21H2 or later and Windows Server 2022, as on Windows 11, and existing data was moved there on Windows 10 21H2 or later. Two groups saw no change: users of the Microsoft Store version and third-party deployments.

For Cowork users, Settings became the place to edit global instructions. Previously, an edit that Claude made to a session's CLAUDE.md could update those instructions, and this version ended that link.

For administrators of third-party (3P) deployments, three switches left the Setup window: Chat, Cowork and Advanced file analysis. Their removal started at 12:00 PM PT on November 10, 2026. A single Unified Claude switch took their place, and it sets the `desktopHome` setting.

A date moved as well. On 3P deployments where Code was the only thing on and `desktopHome` had no value, versions 4.4212.0 to 4.23118.1 turned on Unified Claude from 12:00 PM PT on November 10. Version 5.1231.0 pushed that moment to 12:00 PM PT on December 17, 2026. Updating therefore delayed the switch without cancelling it. An organization that wants only Code sets `desktopHome` to `off`, in whichever place its settings come from.